**We've shipped a few Flutter apps and are now scoping online classes on Zoom's Video SDK. I was told the Zoom plugin's guide treats recording and transcripts as required parts of a class app. Does it?**

It does not. The "Live class / cohort experience" scenario in the Zoom plugin's Video SDK Flutter guide marks both as optional, in the words "Optional transcription and cloud recording control." What the scenario describes without that qualifier is an instructor-hosted session with participant management. A class app that follows the scenario has an instructor as host and handles participants, and it may add transcription or cloud recording control. The Zoom plugin is in Anthropic's knowledge-work-plugins repository on GitHub.